In the logs of an agronomy advice chatbot, every declined Claude API request is stored with the same label, "failed". The developer has started sorting them by hand with keyword rules, hoping to work out which ones deserve a retry and which need a different message to the farmer.

Claude Platform already classifies refusals. The refusal category is the value that carries this classification, and Anthropic's Refusal categories reference documents each value: what it covers and how to handle it. The keyword rules can give way to that value. Log the category with each refusal, read the documented handling for the values that turn up, and branch on them in code. The Refusal responses reference describes the fields of a refusal, which is what the logging code has to read.